The fakechat plugin, a browser UI for testing the channel contract in Claude Code, is installed with a Claude Code command, so a session has to be running first. The user starts one with `claude` and then enters the install command inside it. The part after the `@` sign names the `claude-plugins-official` marketplace.

```
/plugin install fakechat@claude-plugins-official
```